Sometimes a Claude API request fails because of a temporary service issue at Anthropic or a bug in API processing. The first response is to resend with exponential backoff, so that delays increase between attempts. Should the failures continue, the next step is to look at status.anthropic.com. Failures of this kind are reported as HTTP 500 Internal Server Error with type `api_error`.